# Troubleshooting: Claude Adds a Message Before Using a Connector

**Symptom.** You ask Claude for something that needs one of your connectors (a service you have connected to Claude), and an extra message appears before the connector is used.

**Cause.** This is how the On demand mode of Claude's **Tool access** setting behaves. In On demand, connectors stay unloaded until Claude searches for the one that matches your request. Claude identifies the most relevant connectors and loads only those. The extra message is that search.

**Is something broken?** No. The additional step is the known trade-off of On demand. It costs one interaction, and in return it keeps the conversation from running into length limits when you have many tools connected.

**Could the search miss a connector I need?** The search is based on your request and works well for most tasks. When a connector has to be there every time, you have two options: switch to the Always available mode, or set that connector's access individually.

**Checking or changing the mode.**

1. In the chat, type "/" to open the menu, or click the "+" button in the lower left corner.
2. Mouse over "Connectors," then "Tool access."
3. Select the mode you want from Auto, Always available, and On demand.

Before leaving On demand, consider why it was selected. Always available removes the search step by loading every connector at the start, which uses more conversation space upfront.